A machine-learning engineer set a generous workspace disk size for her agents, yet the preflight output still warns that files in `/workspace` will be discarded whenever a sandbox is suspended. Her template contains a leftover emptyDir volume named `workspace`.

That volume is the cause. On the direct path (`-claim-mode direct`), `cma-dispatcher` creates a Sandbox for each CMA session from the SandboxTemplate, and a template that defines its own `workspace` volume keeps it. The preflight passes such a volume when a persistentVolumeClaim backs it. Any other source draws the warning that a suspend discards `/workspace`, and the warning stands even with `-workspace-claim-size` configured.

She has two fixes. She can back the template's `workspace` volume with a persistentVolumeClaim, or remove the volume so that the dispatcher's own `workspace` claim is used.